**Explaining unattributed spend to a budget owner**

"Why isn't this cost under any project?" has six possible answers. The work happened outside a project, or the product doesn't record one. It may predate the organization's access to reporting by project, which is true of most such older usage. Some usage had no project assigned at the time, and some was for a project that the person can't open. Part of every claude.ai Research run's cost is included too. A Usage and Cost Analytics API report grouped by both project and project tag (beta) places all six in rows with no project ID.